Suppose a command-line tool streams Claude API output in Python and should tell its user what went wrong. It puts the full `with client.messages.stream(...)` block, loop included, under one `try` and lists the handlers in this order. Losing the connection is caught as `anthropic.APIConnectionError`, with advice to retry. Being rate limited is caught as `anthropic.RateLimitError`, with advice to wait first. Remaining API errors land in `anthropic.APIStatusError`, whose `status_code` attribute can be printed.

```python
try:
    with client.messages.stream(
        model="claude-opus-5-6",
        max_tokens=64000,
        messages=[{"role": "user", "content": "Summarize the water cycle"}]
    ) as stream:
        for text in stream.text_stream:
            print(text, end="", flush=True)
except anthropic.APIConnectionError:
    print("\nDisconnected; try again.")
except anthropic.RateLimitError:
    print("\nRate limit hit; pause, then try again.")
except anthropic.APIStatusError as e:
    print(f"\nRequest failed with status {e.status_code}")
```